At a manufacturing plant, Windows policy stops the PCs from updating their root certificates automatically. When Ingrid, the systems administrator, installs Claude Desktop on third-party (3P), some machines succeed and others stop with error `0x800B010A`.

The failing machines are likely missing a root certificate. Where Windows policy turns off automatic updates of root certificates, each device needs one of these two before Claude Desktop is installed:

* **DigiCert Trusted Root G4**
* **DigiCert Assured ID Root CA**

Either one is enough, and on a device that has neither, the installation fails with `0x800B010A`. The certificate belongs in the computer's (Local Machine) **Trusted Root Certification Authorities** store. Ingrid checks that store on each PC, adds one of the two certificates where both are absent, and runs the installation again.